The data enrichment category of Anthropic's sales plugin, in the knowledge-work-plugins GitHub repository, goes by the placeholder `~~data enrichment`, its shared name across plugins. Five servers are included under it: Clay, ZoomInfo, Apollo, Lusha and Crunchbase. The plugin's CONNECTORS.md names one other option for data enrichment, Clearbit, which is not among the included servers.